A professor who is setting up a law school clinic in Anthropic's Claude for Legal (GitHub repository anthropics/claude-for-legal) has two jobs that the legal-clinic plugin covers. Recording practice areas, jurisdiction and supervision style is handled by `/legal-clinic:cold-start-interview`. Writing a practice-area guide that lays out intake, pedagogy posture and review gates falls to `/legal-clinic:build-guide`. Both commands are meant for the professor.